**Adding browser use to an existing tool loop: what must change in my handler?**

*The loop already works for my custom Claude API tools.*

Plan for changes in routing and in replies. A `tool_use` block for a member of the computer use or browser use toolset has an extra `toolset_name` field, set to `"computer"` or `"browser"`. Its `name` is the specific member that Claude is calling, such as `screenshot` or `navigate`, so dispatch on the two fields together.

When you reply, copy the same `toolset_name` value into the `tool_result`. A member result that omits it is rejected.

```json
{
  "type": "tool_result",
  "tool_use_id": "toolu_01",
  "toolset_name": "browser",
  "content": [{ "type": "text", "text": "Page loaded." }]
}
```

Member results hold only `text` and `image` blocks, plus one `browser_state` block for browser use; tab-management members return only that block.